**Sign-in method and usage metering in Claude Code**

The sign-in method in Claude Code, either a Claude Enterprise seat or an API key, controls how usage is metered. An Enterprise seat draws on a pool of usage included in the organization's plan, and that pool resets on a rolling window. An API key is billed per token, pay-as-you-go, to the Console or cloud account it belongs to. Apart from metering, Claude Code works the same way under either kind of sign-in.